Choosing `claude-opus-5-6` for an agent in Claude Managed Agents (beta) takes one builder line and one import in Java. The line goes into the `AgentCreateParams` that is passed to `client.beta().agents().create(...)`, and it wraps the model ID string in a typed value:

```java
.model(BetaManagedAgentsModel.of("claude-opus-5-6"))
```

The wrapper class is `BetaManagedAgentsModel`. Import it from the agents package of the beta models, the same package that holds `AgentCreateParams`:

```java
import com.anthropic.models.beta.agents.BetaManagedAgentsModel;
```